**I usually nudge a model with a "please continue" user message. Does that work for a paused Claude turn?**

Leave that message out. For a Claude Messages API response with `stop_reason: "pause_turn"`, on a request that doesn't enable the Resumable Messages beta, the continuation request ends with the assistant message. Build it in two steps:

1. Keep the earlier messages, then add the response's `content` unchanged as an `assistant` message. If it contains a `server_tool_use` block (a call to a server tool such as web search) that has no result block, that block stays in.
2. Send the request with the same `tools` as before, and put no user message after the `assistant` message.

When the response includes a `container`, send its ID back as well so that the turn keeps its files.